A QA specialist notices that a coding agent she supervises writes plenty of interface tests and none for the server side, and she looks for a documented case with a known cause. Anthropic's archived riv2025-long-horizon-coding-agent-demo repository records one. In issue #17, its agent built the backend correctly, in the order shared, infra, backend, frontend, yet all 220 tests were frontend-only. There were zero shared, infrastructure or backend tests.

The project's CLAUDE.md traced the root cause to the harness. A hardcoded screenshot gate in `src/security.py` prevented marking any test as passing without a Playwright screenshot and a console file. Backend tests had no verification path under that rule, so, in the file's words, "the agent rationally wrote only frontend tests." The project addressed this with a backend test verification fix tracked as issue #22.